**Why Zoom URLs show both v2 and v3**

Two version numbers appear in Zoom API addresses because two interfaces are versioned separately. An address ending in `/v3/graphql`, namely `https://api.zoom.us/v3/graphql`, is the endpoint for Zoom GraphQL. An address under `https://api.zoom.us/v2/` belongs to the Zoom REST API, where all requests go over HTTPS with `/v2` in the path. This split is described in the API Architecture reference of the Zoom Plugin, a partner-built Claude plugin in Anthropic's knowledge-work-plugins repository.